An AWS-based team may want image support that matches the Claude API's listed availability: every Claude model, both the Messages API and Claude Managed Agents, and no footnote narrowing image source types or sizes. Amazon Bedrock does not match that description, because it accepts only base64 image sources. The offering that does match is Claude Platform on AWS, whose vision availability is given jointly with the Claude API's.